A community radio station compares two files: a Claude API request for its playlist announcer as first saved, and the same request after a Go script decoded it into a struct and encoded it again. The second file is shorter, though no step reported an error.

Anthropic Go SDK types with `Param` in their names, such as `MessageNewParams` and `ToolUnionParam`, are designed for outgoing requests only. Encoding is correct, so `json.Marshal` is fine for storing or forwarding them. Decoding and then re-encoding can silently lose three things: keys the struct doesn't define, unknown variants of most unions, and explicit nulls on fields that aren't a `param.Opt[T]`, the SDK's wrapper for most optional primitives.

To avoid the loss, the script should attach the original bytes with `param.SetJSON`, which requires SDK v1.20.0 or later.